Claude returned an empty response right after a print shop's agent reported that a preflight check had started. The developer discarded the empty response, and when the check completed, joined "still running" and the outcome into one block. Claude then called `wait` and never relayed the findings.

For async tool calls, the Claude API accepts such a merged block, but text saying that the work is still running can lead Claude to wait and not report the outcome. When a response is left out of `messages`, the last `user` message holds the call's first running result, and the new result is final, the block should be replaced with the new result alone. The job ID, or whatever identifies the work, stays:

```json
{
  "role": "user",
  "content": [
    {
      "type": "tool_result",
      "tool_use_id": "toolu_01",
      "content": "Job 18: 46 files passed, 2 have missing fonts"
    }
  ]
}
```